**Worked example: one workspace's output token limit for Claude Opus 4.7**

An administrator wants the limits that govern `claude-opus-4-7` in one workspace, using the default response of Claude Platform's Rate Limits API. All numbers below are Anthropic's sample values.

First, fetch the workspace's overrides, the values stored on the workspace itself. The Python SDK takes the workspace ID as a positional argument and pages automatically during iteration. An Admin API key is read from `ANTHROPIC_API_KEY`.

```python
import anthropic

client = anthropic.Anthropic()

for entry in client.organization.workspaces.rate_limits.list(
    "wrkspc_01JwQvzr7rXLA5AGx3HKfFUJ"
):
    if entry.models and "claude-opus-4-7" in entry.models:
        for limit in entry.limits:
            print(limit.type, limit.value)
```

The match is the "Claude Opus 4.x" group. Besides `claude-opus-4-7`, it holds `claude-opus-4-5`, `claude-opus-4-5-20251101`, `claude-opus-4-6` and `claude-opus-4-8`, all under shared limits. Two overrides appear:

| `type` | `value` | `org_limit` |
|---|---|---|
| `requests_per_minute` | 1000 | 4000 |
| `input_tokens_per_minute` | 500000 | 10000000 |

Both have `source` set to `{"type": "workspace"}`. The `org_limit` column gives the organization's value for comparison, and would be `null` had the organization set no limit of that type.

No `output_tokens_per_minute` row exists, so the workspace inherits that limiter. To find its value, look at the entry's other fields: `workspace_id`, `rate_limit_id`, `"type": "workspace_rate_limit"`, `group` and `models`. Here `rate_limit_id` is `rlt_016qriyigbdebqkzhMujdHkX` and `group.id` is `rlg_01Kd5wMv8nSq2LcXy6tRfJ4b`. In the sample organization response, one entry has those same strings as its `id` and `group.id`, and it lists `output_tokens_per_minute` as 800000.

The workspace therefore gets 1000 requests, 500000 input tokens and 800000 output tokens per minute for this group.